**I'm adding `text_editor` next to three tools I wrote myself. I figured it needs its own response-handling protocol since it comes from Anthropic. Correct?**

It doesn't. In the Claude API, the execution model is identical for user-defined tools and Anthropic-schema tools (those with a schema published by Anthropic, such as `text_editor`, `bash` and `memory`). Both run on your side, and each call goes through the same steps:

1. Find the `tool_use` block in the response. It holds the tool name and a JSON object of arguments.
2. Run the operation in your own code. For `text_editor`, that is the file edit.
3. Send the output back in a `tool_result` block on the next request.